The Claude Enterprise security center reports four things about each security control: the current value, the recommended value where there is one, whether the control passed, and where to change the setting. A recommended value doesn't exist for every control, so that item appears only when there is one. The recommendations come from Anthropic's recommended configuration, against which the page compares the organization's Claude settings.